Merge or overwrite? For a Claude Tag Bundle credential, the answer depends on its type. Credentials of type `gcp_service_account_key` and `oauth2_jwt_bearer` merge: fields left out of `auth` stay put, and an optional one set to `null` is reset. Credentials of type `basic` and `bearer` overwrite, so send the complete object. In every case the update repeats the existing `type`, because the beta Claude Tag API for Claude Enterprise organizations offers no type change. Delete and re-add the credential to switch. Changing a setting in `auth` also requires sending the secret.